**Q: In the React example from the Zoom plugin's Component View skill, am I right that the event handler only changes the "joined" flag on two connection states?**

Yes. Component View is the embeddable form of the Zoom Meeting SDK for Web, and its `connection-change` event delivers a `payload.state` of `'Connecting'`, `'Connected'`, `'Reconnecting'` or `'Closed'`. The handler in the skill's React example reacts to two of these. When the state is `'Connected'`, it calls `setIsJoined(true)`. When the state is `'Closed'`, it calls `setIsJoined(false)`. The handler has no branch for `'Connecting'` or `'Reconnecting'`, so it leaves the flag unchanged for those states.

```tsx
const handleConnectionChange = (payload: any) => {
  if (payload.state === 'Connected') {
    setIsJoined(true);
  } else if (payload.state === 'Closed') {
    setIsJoined(false);
  }
};
```